**Q: My handler for `system/model_fallback` only covers a missing model or denied access. Those are the only cases where the TypeScript Agent SDK sends it, correct?**

Not since version 0.3.174. That release of the Claude Agent SDK for TypeScript began delivering the `system/model_fallback` message to SDK consumers for all fallback triggers. The two you handle, `model_not_found` and `permission_denied`, were joined by `overloaded`, `server_error` and `last_resort`.

The message's `trigger` field, which names the reason for the fallback, gained the values `server_error` and `last_resort` in the same release. On 0.3.174 and later, extend your handler to cover all five triggers: `model_not_found`, `permission_denied`, `overloaded`, `server_error` and `last_resort`.